**`plugin_marketplaces.list()` as the source of marketplace IDs**

`client.organization.plugin_marketplaces.list()` calls `GET /v1/organizations/plugin_marketplaces` in the Claude Enterprise Plugins API and fetches further pages automatically in Python. It yields marketplace IDs, including those of marketplaces with no plugins yet, for use in uploads or in filtering the plugin list. `.retrieve()` maps to `GET /v1/organizations/plugin_marketplaces/{marketplace_id}` and returns one marketplace.

```python
import anthropic

client = anthropic.Anthropic()

for m in client.organization.plugin_marketplaces.list(owner_type="organization"):
    print(m.id, m.name)
```

The library marketplace shows up only after something has first been created in it, in claude.ai or through the API.